**Glossary: settings that matter when a model is newer than a self-hosted Claude Managed Agents server**

Agents on a self-hosted Claude Managed Agents server name models by Claude API ID, such as `claude-opus-5-6`, and the server translates that ID for the provider chosen in `inference.provider`. The terms below come up when an agent needs a model that is newer than the server's release.

**`model_id_overrides`.** The place to add a newer model when the provider is `vertex`, meaning Claude Models on Google Cloud (Google managed), or `foundry`, meaning Microsoft Foundry.

**`model_map`.** The equivalent for `gateway`, the provider value for a model gateway that you run. Every model that the server uses through the gateway must be listed here, so a new model gets no special procedure: it is added like the older ones.

**`model_id_prefix`.** An Amazon Bedrock setting (`bedrock`). When none of a model's inference profiles has an ID that begins with this prefix, Bedrock is listing the model under another ID. The server may then not find the model, and saving an agent fails with `model is not supported` until you map the model's ID.

**Model entry.** An entry for a model in the server's settings. The next two settings belong to model entries.

**`effort_default`.** Set it in any model entry that you add. A model whose entry omits it can inherit the default effort level of an earlier model.

**`system_message_supported`.** Review it before turning on `system.message` events. Those events start out off for a newer model under all five providers: `anthropic`, `bedrock`, `vertex`, `foundry` and `gateway`.

After changing any setting, restart the servers.